# Code Review: Adding Web Search to a Health Q&A App

The change under review enables Claude's built-in web search tool in a Python app, using the schema format from the Claude Academy course "Claude with Google Cloud's Vertex AI".

```python
web_search_schema = {
    "type": "web_search_20250305",
    "name": "web_search",
    "max_uses": 5,
    "allowed_domains": ["nih.gov"]
}
```

**On the planned search handler.** The description mentions a follow-up task to write a function that runs the searches. Please drop that task. Other tools need the developer to provide an implementation, but for web search Claude takes care of the entire search process automatically. This schema is all we have to supply.

**On `max_uses`.** Keep it. One user question can lead to several searches, since Claude might follow up on its initial results. This field caps how many searches Claude can perform, which protects us from excessive API calls.

**On `allowed_domains`.** Approved. The field confines searches to the domains listed, so this configuration searches only nih.gov.

**On the front end.** The UI currently prints Claude's text and discards everything else, and I am requesting changes here. The web search response is structured for rich rendering. The typical layout displays text blocks as regular content, lists the search results as references at the top, places citations inline with links back to the original material, and highlights the cited text. Without those citations, our users cannot check where a claim came from or follow how Claude reached its conclusion. Showing the evidence behind an answer is how the citation system builds trust.